To enlarge the output limit, the author of a Java solar-panel yield reporter rebuilds the whole request from scratch: model, tools, messages. One day he forgot the tool.

The Java SDK tool runner (beta), which runs Claude's tool calls in a loop, lets him copy what is already there. `runner.params()` returns the current parameters, `toBuilder()` makes them editable, and `setNextParams()` installs the result. A reply cut off at the limit carries the `MAX_TOKENS` stop reason:

```java
for (BetaMessage message : runner) {
    if (BetaStopReason.MAX_TOKENS.equals(message.stopReason().orElse(null))) {
        long current = runner.params().maxTokens();
        if (current >= 8192) {
            break;
        }
        long doubled = Math.min(current * 2, 8192);
        runner.setNextParams(runner.params().toBuilder()
            .maxTokens(doubled)
            .build());
    }
}
```

Calling `setNextParams()` inside the loop drops the message that was just yielded. The next iteration sends the new parameters unchanged, so the same conversation goes out again with a larger budget.